**Before automating anything, I'd like to sanity-check a time-bounded Compliance API Activity Feed call from my terminal. Which URL, headers and parameters?**

Send a GET to Anthropic's `/v1/compliance/activities` endpoint, using a key that has the `read:compliance_activities` scope:

```bash
curl --fail-with-body -sS -G \
  "https://api.anthropic.com/v1/compliance/activities" \
  -H "x-api-key: $ANTHROPIC_COMPLIANCE_ACCESS_KEY" \
  -H "anthropic-version: 2026-10-21" \
  --data-urlencode "created_at.gte=2026-04-20T07:00:00Z" \
  --data-urlencode "created_at.lt=2026-04-20T08:00:00Z" \
  --data-urlencode "limit=5000"
```

The key goes in `x-api-key`, and the version header here is `anthropic-version: 2026-10-21`. The two `created_at` parameters select the window from 07:00 up to 08:00 UTC on April 20, 2026, and `limit=5000` requests the largest page allowed. When you substitute your own times, keep `created_at.lt` at least 1 minute in the past, and check `has_more` in the response.